**Customers run our Managed Agents app on different platforms, and we want to test async tools against just one model. How do we choose one that's listed everywhere?**

Start from the list for Claude Platform on AWS. Every model on it is also listed for the Claude API and Claude Models on Google Cloud (Anthropic managed), so any of its 11 entries covers all three platforms: Claude Fable 5.2, 5.1, or 5; Claude Opus 5.6, 5.5, 5, or 4.8; Claude Sonnet 5.6, 5.5, or 5; or Claude Haiku 5.5.

Avoid Mythos for this purpose. Claude Mythos 5.2, 5.1, and 5 support async tools in Claude Managed Agents on the other two platforms, but they don't carry over to Claude Platform on AWS. The feature is in beta on all three.